At a fintech startup, every Claude Code session launches with Remote Control on because the company's managed settings say so. The maintainer of one repository would prefer sessions there to start without it.

The `remoteControlAtStartup` key allows this from the project level:

```json
{ "remoteControlAtStartup": false }
```

Claude Code honors that `false` even when a managed source sets `true`. Committed in `.claude/settings.json`, it reaches everyone working in the repository. Placed in `.claude/settings.local.json`, it affects only the maintainer in that project.

The exception works in one direction: a `true` in either of those two files is ignored, so they can't switch the feature on at startup. A server-managed `true` is a separate case, handled under enabling Remote Control for all sessions, and the maintainer should check whether the company's value arrives that way.